# Hook and skill keys in the Agent SDK's `managedSettings` option

An application built on the Claude Agent SDK can hand settings to Claude Code through the `managedSettings` option. Claude Code calls keys that arrive this way *parent settings*, meaning settings supplied by the host process that launched it. They do not outrank the administrator: where an administrator deploys managed settings on the machine, Claude Code can ignore parent settings unless that administrator lets an embedding host add policy. The keys covered here work in `managedSettings` from Claude Code v2.1.309 or TypeScript Agent SDK v0.3.309 onward.

**Turning hooks off.** With `disableAllHooks: true`, user, project and local hooks stop, and so do hooks declared in agent frontmatter or in the SDK's `settings` option. Two kinds carry on: the application's own SDK hook callbacks, and hooks an administrator set in managed settings. The application has no way to switch off the administrator's hooks.

**Keys that are ignored.** Claude Code disregards `hooks` in `managedSettings`. It also disregards `allowedHttpHookUrls` and `httpHookAllowedEnvVars` when they contain entries. Those values belong in the SDK `settings` option.

**Empty lists.** The same two allowlists do count when they are empty, unless the administrator defines `hooks` or enables a plugin:

- `allowedHttpHookUrls: []` means no HTTP hook runs, apart from URLs that another settings source lists.
- `httpHookAllowedEnvVars: []` limits HTTP hook headers to environment variables that another settings source lists.

**Skills.** `disableSkillShellExecution: true` takes effect as passed.

A `managedSettings` value that uses only forms Claude Code can honor looks like this:

```json
{
  "disableAllHooks": true,
  "allowedHttpHookUrls": [],
  "httpHookAllowedEnvVars": [],
  "disableSkillShellExecution": true
}
```